No new credential is needed to read verifiable Access Transparency records when an organization already has Activity Feed access, because the key and scope that work for the feed also work here. The requests go to Anthropic's Compliance API. What they reach is the transparency log (beta), which belongs to Access Transparency. That means the organization has to be an eligible customer, and Anthropic keeps a log for it only after Access Transparency has been turned on.